**How Andy Fang of DoorDash runs Claude Code: a working routine**

Boris Cherny, creator of Claude Code, asked DoorDash co-founder and CTO Andy Fang about his coding setup during Anthropic's Office Hours interview. The steps below restate the routine that Fang described. It is one person's practice, not a requirement of the tool.

1. **Pick an interface.** Fang said that the terminal is his usual choice for coding. He sometimes experiments with the desktop app.
2. **Let the agent write.** He set a goal for himself of not writing code manually, so he tries to have Claude Code, the agent, produce basically everything.
3. **Set up several repositories.** He has multiple repositories ready to work in.
4. **Use a git worktree when sessions share a repository.** If he wants more than one session on the same repository, he uses a git worktree, which he said allows him to code in the repo without conflicts.
5. **Run work in parallel.** He tries to have a couple of sessions going at a time.

**The cost that both speakers named.** Cherny said that this way of working is the most fun he has ever had coding, since he can prototype and iterate very fast and the result is what he always cared about most. He also described the other side: with many agents running, a person is constantly context switching, meaning moving attention from one task to another, and that is hard. Fang agreed and called it "very mentally taxing at times."